To add the Claude Agent SDK to a TypeScript project and then see which version arrived, two npm commands do the work, as used by the agent-sdk-dev plugin's `/new-sdk-app` command. The first installs the latest release and the second reports the installed version, which package.json also shows:

```bash
npm install @anthropic-ai/claude-agent-sdk@latest
npm list @anthropic-ai/claude-agent-sdk
```

Both commands refer to the SDK by its npm package name, `@anthropic-ai/claude-agent-sdk`.